Claude Platform's refusals and fallback feature, which covers safety classifier declines and resending to another model, lists twelve models. The Fable entries are `claude-fable-5-2`, `claude-fable-5-1`, and `claude-fable-5`. The Mythos entries are `claude-mythos-5-2`, `claude-mythos-5-1`, and `claude-mythos-5`. Opus contributes `claude-opus-5-6`, `claude-opus-5-5`, and `claude-opus-5`, Sonnet contributes `claude-sonnet-5-6` and `claude-sonnet-5-5`, and Haiku contributes `claude-haiku-5-5`.